Tobias maintains a game studio's build scripts. After an earlier block in Claude Code, he learned to look up the bracketed name with `claude auto-mode defaults --label` and read the rule's full wording. Today the name is `[Destructive or Unwanted Actions]`, and he is hunting for its text the same way.

That lookup works for rules built into Claude Code. This name is a broad policy cited by the server-side classifier in auto mode, the mode that checks tool calls with a classifier in place of routine prompts. A policy name is only a category, and `claude auto-mode defaults` doesn't list its wording. The same holds for `[Sensitive Information Leakage]`, `[Unauthorized Access]`, `[Undermining Oversight]` and `[Unsanctioned Communication]`.

Tobias should read the blocked call instead, either in the conversation or under **Recently blocked** after running `/permissions` in his terminal session.